Replacing every retired Sonnet ID with one model string would depart from Anthropic's recommendations, which name two targets. On the Claude API, the older group (Claude Sonnet 3, 3.5, 3.7 and 4) maps to `claude-sonnet-5-5`. One model falls outside that group, and its developers were told of the coming retirement on September 30, 2026, in a notice that pointed them to `claude-sonnet-5-6`. That exception is Claude Sonnet 4.5, identified as `claude-sonnet-4-5-20250929`.